**When the browser executor cannot see your application's files**

Some deployments of Claude's browser use tool (`browser_toolset_20260801`) run the executor where the application's files are out of reach. Uploads still work there: stage the files for the browser, assign identifiers whose meaning you define, and limit their resolution to what was staged for the current task. Those identifiers travel in the `document_ids` input of the optional `file_upload` member. Where the executor does read the files directly (the same situation in which you fill in a download's `path`), filesystem locations go in `paths`, which need equally tight scoping.